**Q: My understanding is that the two modes of `modernize-assess` serve different audiences: one ranks many systems for a committee, and the other goes deep on one system for an engineering leader. Is that accurate?**

Yes. In Anthropic's code-modernization plugin for Claude Code, `modernize-assess` has a Portfolio mode and a Single-system mode. Portfolio mode, selected with `--portfolio <parent-dir>`, sweeps every immediate subdirectory of the parent directory and produces a heat-map that a steering committee can use to sequence a multi-year modernization program. Single-system mode, selected by passing a system name, assesses that one system so that a VP of Engineering could take a fact-grounded brief into a budget meeting.